**Q: What whiteboard events does the Zoom Video SDK for Web give me? I mainly need to react when another participant's whiteboard starts or stops.**

Two whiteboard events exist. The one you want is `peer-whiteboard-state-change`, which fires when a peer's whiteboard state changes. Its payload has `action`, either `'Start'` or `'Stop'`, and `userId`, a number. The other is `whiteboard-status-change`, which fires when whiteboard status changes and passes the handler a `WhiteboardStatus` value directly, with no object around it.

```typescript
client.on('whiteboard-status-change', (status: WhiteboardStatus) => {});

client.on('peer-whiteboard-state-change', (payload: {
  action: 'Start' | 'Stop';
  userId: number;
}) => {});
```